**`CLAUDE_CODE_ENABLE_TELEMETRY`**

`CLAUDE_CODE_ENABLE_TELEMETRY=1` is required for the Claude Agent SDK to export OpenTelemetry data to a collector. Alongside it, choose at least one exporter. There are three independent signals: metrics, log events, and traces (in beta). Each one has its own enable switch and its own exporter, so you can turn on only those you need. This Python dictionary enables metrics and nothing else:

```python
OTEL_ENV = {
    "CLAUDE_CODE_ENABLE_TELEMETRY": "1",
    "OTEL_METRICS_EXPORTER": "otlp",
}
```